**Choosing 8, 26, 37 or 42 filings**

For a first look at how the pipeline works, 8 short deal-window filings are enough, and the `quickstart` tier supplies them. More documents with less total text than the default `core` set means 26 smaller deal-window filings, the `mini` tier. A larger data room of 37 filings is `standard`. Every filing in the deal window, 42 in all, is `full`, though it lacks the FY2022 annual report found in `core`. These four document sets are the alternatives to `core` in the knowledge-wiki quickstart of anthropics/claude-quickstarts.